**Q: Claude built a web page for us and dropped a link in our Slack thread. Will it vanish when the task ends, and who's able to look at it?**

That page is a Claude Tag artifact: a web page that a session publishes, hosted on claude.ai, with the link posted in the thread. It doesn't disappear with the task. The page stays available after the session's sandbox is released.

Access follows the Slack channel it came from. Anyone with access to that source channel can open the page. If the channel is public, that means everyone in the workspace can open it, including people who never joined the thread.